A farm-equipment rental company runs its own loop that passes model-written scripts to a spare server. Its lead developer wants that hosted, but first must tell management whether the option is finished, where it runs and which models it accepts.

The fit is Claude Managed Agents, and it is in beta, with the beta header `managed-agents-2026-04-01`. The beta status holds on all three supported platforms: the Claude API, Claude Platform on AWS and Claude Models on Google Cloud (Anthropic managed).

Supported models come from five families: Fable, Mythos, Opus, Sonnet and Haiku. Examples are `claude-fable-5-2`, `claude-mythos-5-2`, `claude-opus-5-6`, `claude-sonnet-5-6`, `claude-haiku-5-5` and `claude-haiku-4-5-20251001`. The company could therefore try `claude-haiku-5-5` for booking cleanups and `claude-opus-5-6` for fleet reports, both within Managed Agents.